**How a large icon can make Claude drop `serverInfo`**

About 16,000 characters of JSON is the room Claude allows for an MCP server's `serverInfo`, and inline icons count toward that total along with everything else in the object. Past the limit, Claude discards all of it. Developers declaring an MCP App icon should therefore put a single inline icon there, between 64 and 128 px and smaller than 10 KB. These numbers form the size rule for declared MCP App icons.